Mei has turned her insurance agent into one-shot requests by pasting all records into a single message. Her system prompt still describes a step-by-step investigation, but the lookup tools that used to pace it are gone.

For the Claude Batch API, which needs independent single-shot requests, the prompt itself must carry the sequence. The Claude Cookbook's cost guide (August 9, 2026, Sonnet at medium effort) puts the standard-investigation records first, in the order the system prompt names them, with supplementary records after. It restates the procedure as a reading order, says the file is complete, and asks for exactly one terminal tool call (a tool that records the decision). Its prompt ends with this Python string:

```python
"The case file above is complete and there is no way to request more records. "
"Review the claim record, the policy, the claim history, and the fraud-indicator "
"score in that order, as the standard investigation requires, then decide per the "
"manual by calling exactly one terminal tool."
```